A code review in Claude Code v2.1.196 or later can return its results as structured data for Claude Code to render, instead of as printed text. Up to 32 findings fit in one call, sorted so the worst comes first. A review where nothing survived sends an empty list:

```typescript
const input = { findings: [] };
```

The tool that carries this list is `ReportFindings`, and the TypeScript Agent SDK defines its input type.